**Q: Strange one: `/skills` in Claude Code shows two skills whose names look exactly the same, and one is supposed to come from my claude.ai account. How do I know which is which?**

One possible cause is a look-alike letter. Claude Code treats a name that differs only by a look-alike letter from another alphabet as a different name, even though the two appear identical on screen. The label is how you tell them apart. A synced skill, meaning one downloaded from your claude.ai account, is grouped under `claude.ai sync` in the `/skills` menu and in `/context`. The `/` command menu also marks it as coming from claude.ai.